Users of a mobile game attach short looping screen recordings to bug reports, saved as animated GIFs. The triage tool forwards them to the Claude API as images. The developer notices that the glitch shown midway through a clip is never mentioned, and also worries that every frame is being billed.

One rule explains the first observation and removes the worry. For an animated GIF sent as image input, the Claude API uses only the first frame. The GIF and a PNG of that first frame count as the same number of input tokens. Anthropic relied on this in an issue-triage measurement on Claude Sonnet 5.5, where a PNG of the first frame replaced the GIF.

Converting a GIF to its first frame therefore saves no input tokens. To have a later moment examined, the tool should extract that frame and send it as a still image.